**Q: How can I tell why a Managed Agents tool call got its permission decision? And why do some denied custom tool calls show no explanation object at all?**

Read the `evaluation` field on the tool use event in Claude Managed Agents (beta). It identifies which resolved `permission_policy` produced `evaluated_permission`. Its `type` is `always_allow` (accompanying `allow`), `always_ask` (accompanying `ask`), or `auto`, which means the server judged this invocation individually.

```json
{
  "evaluated_permission": "ask",
  "evaluation": { "type": "always_ask" }
}
```

On `agent.custom_tool_use`, `evaluation` is missing in two cases. One is when `evaluated_permission` is itself absent. The other is when the server refused the call before any policy applied, for example because the tool was removed from the session. That refusal has `evaluated_permission` `deny`, and it accounts for the denied calls you see without an `evaluation`.